Claude for PowerPoint builds its visual layouts from native PowerPoint shapes and text boxes. Native here means ordinary PowerPoint objects, as opposed to a static image placed on the slide. When Claude turns a bullet list into a set of content blocks, for example, the user can move, resize, recolor, and edit every element individually afterward.